The batch reminder and the advisor reminder, two experimental nudges in Anthropic's May 13, 2026 guide to computer and browser use with Claude, prompt a model to recall its batch tools and its advisor tool. Anthropic describes both as light-touch context injections, not system-prompt rewrites, and puts their cost at a few tens of input tokens per append. It adds a warning: if the system prompt is already long or cache breakpoints are precisely placed, the developer should weigh whether the lift is worth the added cache invalidation risk.